A version number alone won't hold Argo CD 3.1 or later to the Claude Enterprise MCP tunnel chart you checked. With a version as the revision, the cluster receives whatever chart the registry happens to serve. Pinning takes the verified digest, placed in `targetRevision` of an `oci://` source, alongside `repoURL` and a `path` of `.`:

```yaml
source:
  repoURL: oci://us-docker.pkg.dev/anthropic-public-registry/charts/tunnel
  path: .
  targetRevision: <chart-digest>
```